**Q:** Longtime Go SDK user. My type switch on the tool runner's result has `case anthropic.TextBlock:` as usual, yet I get no text out. What's wrong?

**A:** The case names the wrong type. The Anthropic Go SDK's tool runner is in beta, so `runner.RunToCompletion` returns a `*BetaMessage` whose `Content` is `[]BetaContentBlockUnion`. Text blocks in that slice narrow to `anthropic.BetaTextBlock`, the Beta-namespace type, and not to `anthropic.TextBlock`. Change the case:

```go
message, err := runner.RunToCompletion(context.Background())
if err != nil {
    log.Fatal(err)
}

for _, block := range message.Content {
    switch block := block.AsAny().(type) {
    case anthropic.BetaTextBlock:
        fmt.Println(block.Text)
    }
}
```

`AsAny()` exposes the concrete block inside each union value, which lets the switch select on its type. Within the matching case, `block.Text` holds the text that Claude wrote.